Binder Gauntlet's PD-L1 back-test, in Anthropic's life-sciences repository, used known binders that each have a public PD-L1 co-crystal structure. Structure predictors are trained on that public database, so the back-tests page warns that some complexes may be partly recalled. Recall did not rescue atezolizumab, durvalumab or the single-domain antibody KN035, which the screen of ESMFold2 and Protenix still missed, but the page says it may flatter the binders that were found.